**How Claude Code avoids hanging on a dead connection**

If a connection dies while a model response is streaming, Claude Code ends the request with a failure instead of waiting indefinitely. Silence is measured in several ways: headers that never come, events that stop parsing, and bytes that stop arriving. Four timers do the measuring, each running independently and covering particular providers or connection types. They are named the first-byte deadline, the event-level watchdog, the byte-level watchdog, and the body idle timeout.